Switching accounts or organizations in Claude affects Claude-made iOS Home Screen widgets (beta on Pro, Max, and Ultra) in one of two ways. A widget loses the counts, streaks, lists, and other data entered into it if it uses a connected app or the person's location, or if it gets its content from a scheduled task or a chat. Other widgets keep their entered data until the person switches back.